`group_id` is the only path parameter of the Claude API's Get Compliance Group endpoint, `GET /v1/compliance/groups/{group_id}`. It is a string, and it holds the group's tagged ID, which looks like `rbac_group_abc123`. The value replaces the `{group_id}` placeholder in the route and decides which group the response describes. With that sample ID, the request line reads:

```
GET /v1/compliance/groups/rbac_group_abc123
```